**`/claude-api upgrade` in Claude Code**

`/claude-api upgrade` is a Claude Code command that migrates Python projects from version 0.x of the `anthropic` package to version 1.x. It was added in Claude Code 2.1.239, released on August 21, 2026.

```
/claude-api upgrade
```

That release also updated the Python reference inside the `claude-api` skill, which comes bundled with Claude Code, to cover `anthropic` 1.x. One difference the updated reference recorded concerns timeouts: in 1.x they use `anthropic.Timeout`, not `httpx.Timeout`.